**Why clear content that still fits?**

Fitting within limits is not the only reason to trim what is sent to Claude. More context yields diminishing returns, and irrelevant material makes the model less focused on the task. A developer therefore gains from choosing what Claude receives, not only from cutting tokens to save money. On the Claude Platform, the beta feature built for this kind of selective removal of specific content from an expanding conversation history is called context editing.